Posting a payload such as `{"my_param": True}` to an endpoint that the Anthropic Python SDK doesn't document takes three pieces: a path, given first; the payload, passed as `body`; and `cast_to`, set to `httpx2.Response` after `import httpx2`. Calling `.json()` on the returned response gives the JSON to print. The method that accepts these pieces is `client.post`, shown with the placeholder path `/foo`:

```python
import httpx2
from anthropic import Anthropic

client = Anthropic()
response = client.post("/foo", cast_to=httpx2.Response, body={"my_param": True})
print(response.json())
```